**Q: Is `response.content[-1]` safe on the last response of a resumable turn? I've always assumed there's at least one block.**

That assumption can fail. In Resumable Messages, the Claude API beta enabled by the `resumption-2026-10-08` header, `content` holds only complete blocks. A block that the response stopped inside is left out, which can leave the array empty, so guard the index.

The output isn't lost. Read it from `incomplete_content`, or from the stream events of that block, and show it to the user if you like. Don't show it when `stop_reason` is `refusal`. Items in `incomplete_content` are informational and don't go back in `messages`. Such a response can include fields like these:

```json
{
  "content": [],
  "incomplete_content": [{ "type": "incomplete_text", "text": "An ind", "citations": null }],
  "stop_reason": "max_tokens"
}
```